# Decision Guide: Which Anthropic Privacy Route Fits Your Question?

Several privacy questions about Claude sound alike but lead to different places. Match your situation to one of the cases below.

**Your question concerns a commercial product.** Claude for Work and the Anthropic API are commercial products, and a separate Privacy Center article addresses them. The guidance on privacy rights requests about training data is written for consumer products such as Claude Free, Pro and Max. It also applies when an account on one of those plans uses Claude Code.

**You use Claude and want to adjust your model improvement privacy settings.** Anthropic provides separate guidance on changing those settings, so a training-data rights request is not the route for this.

**You think your personal data may be in Anthropic's training material.** This is what a training-data privacy rights request is for. It concerns the material from which Anthropic develops and trains its AI models, with data from public websites as one example.

**You saw your personal data in something Claude wrote.** You can contact Anthropic with this concern. Anthropic uses techniques that can reduce the likelihood of Claude reproducing training data, and the option to get in touch exists for cases where you are still worried about a response.

**You want to understand your legal rights first.** Laws like the GDPR and UK GDPR give individuals certain rights over their personal data. These include objecting to its processing and asking for its erasure or correction. Anthropic's Non-User Privacy Policy has more detail.